Nothing is sent until the person hosting an interview has seen a preview and confirmed it. The preview lays out who will receive what. Participants can be brought in through email invitations or through a public link, which the host switches on and can post anywhere. This preview-then-confirm sequence is how Qode's Tracy AI Interviewer, a Claude marketplace plugin for one-to-one AI interviews, handles invitations.